**Briefing: the Assemble Pro plugin in the Claude marketplace**

Assemble Pro is a plugin for construction takeoff and estimating. It appears in the plugins area of the Claude marketplace, at claude.com/marketplace/plugins/assemble-pro, and it carries the "Anthropic verified" label. The plugin and its maker share a name: the marketplace credits it as "Made by Assemble Pro."

Two construction terms define its purpose. Takeoff is the work of measuring a project's drawings to find out how much is to be built. Estimating is the work of putting prices on a job and presenting them as an estimate.

The marketplace listing summarizes the plugin in a single line: "Construction takeoff and estimating: measure PDF drawings, price jobs from your library, and build and send estimates in Assemble." That line names three capabilities:

- **Measurement.** Users measure drawings, and the format that the listing names for those drawings is PDF.
- **Pricing.** Jobs are priced from the user's own library.
- **Estimates.** Users build estimates and send them, and the listing places this work in Assemble.

The first capability is the takeoff half of the plugin's purpose. The second and third make up the estimating half.